Every Monday a deputy general counsel writes to a dozen law firms asking where each case stands. He has also never written down his company's appetite for risk or its preferred memo format.

Two skills in `litigation-legal`, the Litigation Counsel Plugin from Anthropic's claude-for-legal repository, address both gaps. The `cold-start-interview` skill builds the house practice profile, which persists across every matter and covers risk calibration, landscape and style. The `oc-status` skill (OC means outside counsel) drafts the weekly status-request emails for the whole portfolio, as markdown and as Gmail drafts.

```
/litigation-legal:cold-start-interview
/litigation-legal:oc-status
```

Gmail drafts need a Gmail MCP server that is configured and authenticated in his environment, since it is not bundled with the plugin. Without it, `oc-status` falls back to markdown drafts in `oc-status/[YYYY-MM-DD]/[slug].md`, which he sends by hand.